**Reading a complete Sentry event**

To see everything Sentry recorded for one event, including its exception, breadcrumbs, request and threads (held in `entries[]`) along with `tags`, `contexts` and `sdk`, request it by its ID under its project. To browse a project's events instead of one, drop the ID and read the raw stream, optionally with `full=true`. The sentry-api skill in Anthropic's claude-tag-plugins repository gives these two paths, shown here with the example slugs `acme` and `backend`:

```
GET /api/0/projects/acme/backend/events/{event_id}/
GET /api/0/projects/acme/backend/events/
```